A team lead at a software company wants a short checklist to help his engineers decide when to bring AI into their work. His own draft has grown to twenty bullet points that nobody reads. Claude Academy's AI Fluency Framework Foundations course offers a tighter structure in its Delegation competency, the skill of deciding which work to do yourself, which to share with AI, and which to hand over. Delegation has three key components. Problem Awareness is understanding your goals and the work involved in reaching them. Platform Awareness is knowing what different AI systems can do. Task Delegation is strategically dividing the work between you and AI. The lead can replace his list with three questions, one per component: What are we trying to achieve, and what work does it take? What can these AI systems do? Who takes which part?